An IT administrator holds the Admin role in a Claude Enterprise organization and wants to feed usage numbers into a reporting tool. On the Organization settings > API page he finds no option for it, and neither does a colleague with the Owner role. He starts drafting a support ticket about broken permissions.

The ticket isn't needed. Owners and Admins don't see the Analytics API, Claude's programmatic route to the analytics dashboard's metrics, on that page at all. That is expected behavior, not a permissions error.

The fix is to ask the organization's Primary Owner, who alone can do the setup. On the same page, the Primary Owner turns on Analytics API under APIs, then clicks "+Create key" under Keys and selects the `read:analytics` scope.